`enforcement_actions` on a Claude API user profile lists the open restrictions and bans that Anthropic has placed on that end customer's profile, and `enforcement_status` summarizes them in one value. Anthropic can add values to these fields, so each has a fallback for values that your code doesn't recognize. Read an unknown `type` on an action as `restriction`, an unknown `reason` as `unspecified`, and an unknown `action` as `null`. Handle an unknown `enforcement_status` as `restricted`.